A university lab administrator wants an inventory of everything the lab's agent has scheduled, split into jobs saved on disk and jobs that exist only in the current session. Her script for the Claude TypeScript Agent SDK filters on `durable === true`, and the saved column comes out empty.

The `CronList` tool returns both kinds: durable jobs from `.claude/scheduled_tasks.json` and session-only jobs from the current session. A session-only job carries `durable: false`, while jobs read from disk omit the field, which explains the empty column.

```typescript
type CronListOutput = {
  jobs: {
    id: string;
    cron: string;
    humanSchedule: string;
    prompt: string;
    recurring?: boolean;
    durable?: boolean;
    nextFireAt?: number;
  }[];
};

const sessionOnly = (o: CronListOutput) =>
  o.jobs.filter((j) => j.durable === false);
const fromDisk = (o: CronListOutput) =>
  o.jobs.filter((j) => j.durable !== false);
```

Each job always has `id`, `cron`, `humanSchedule` and `prompt` for her report.